The choose-zoom-approach skill in the partner-built Zoom plugin gives Claude two guardrails that separate Zoom's Meeting SDK from its Video SDK. The first reads: "Do not recommend Video SDK when the user actually needs Zoom meeting semantics." The second reads: "Do not recommend Meeting SDK when the user needs a fully custom session product." The skill associates the Meeting SDK with embedded Zoom meetings and the Video SDK with fully custom video experiences.